Lacking Claude Console access doesn't stop you from calling Claude Models on Google Cloud (Anthropic managed), but it does keep you from the page that shows one value your requests need. A colleague who can open the Claude Console, for example one with `roles/claude.admin` on the project, can look it up for you. Ask that person to go to **Settings > Workspaces** and send you the value that starts with `wrkspc_`, which is the workspace ID.